Suppose a system prompt for Claude Opus 5.6 is split in two: brief instructions followed by lengthy reference text. Which block gets the prompt caching marker in Ruby? The final one. In the Anthropic Ruby SDK both blocks go into the `system_:` array, and the closing entry receives the `cache_control` key with type `"ephemeral"`.

```ruby
client.messages.create(
  model: :"claude-opus-5-6",
  max_tokens: 16000,
  system_: [
    { type: "text", text: instructions },
    { type: "text", text: reference_text, cache_control: { type: "ephemeral" } }
  ],
  messages: [{ role: "user", content: "Summarize the key points" }]
)
```